Someone on a plant floor who says "the machine is down" or asks "what's wrong with this machine" is making the sort of request that one Claude for Manufacturing skill is intended to handle. The same holds for "why does this keep failing," "diagnose this," and "which machines are hurting us most." All five phrases appear as triggers in the description of `breakdown-diagnosis`, the plugin's skill for ranking likely causes of machine failures.